# Reference: Six Ethical Tensions for Teachers Using AI

According to the Claude Academy course AI Fluency for K-12 Educators, following rules is only part of responsible AI use. Policy leaves gray areas where it gives no clear answer, and there an educator needs pedagogical and ethical judgment. The course's ethics lesson names six tensions that help a teacher say what is at stake in those gray areas.

| Tension | What it asks the educator to consider |
|---|---|
| Dependency | When relying on AI might take the place of thinking that students need to do for themselves |
| De-socialization | When AI could displace human interaction, collaboration or relationship-building |
| Bias | When AI might reinforce narrow perspectives, stereotypes or inequities that already exist |
| Student agency | Whether the student, the educator or the system controls how AI is used |
| Equity of access | Who benefits from AI, and who may be left out because of access or resources |
| Environmental impact | How the energy use, compute demand or scale of AI systems enters into ethical decisions |

An educator is not asked to address all six. The exercise calls for one or two, chosen because they feel most important or most unresolved at the moment, along with a brief note on why each matters in that educator's own context. The list is also open: a teacher whose main worry appears nowhere in the table can name that concern instead.

Each tension is framed as a question for the teacher to answer. A teacher who runs many group projects might find that de-socialization stands out, while a colleague whose students differ widely in resources might choose equity of access.